**My Claude API profile shows `reference_id: "user_12345"`. I assumed that's the value that goes in the URL when I fetch the profile. Right?**

No, the URL takes the profile's own ID. The Get User Profile endpoint, `GET /v1/user_profiles/{user_profile_id}` in the beta part of the Claude API reference, has a single path parameter. It is named `user_profile_id`, it is a string, and its value starts with the prefix `uprof_`. An ID such as `uprof_011CZkZCu8hGbp5mYRQgUmz9` has the right shape, and it is what the profile returns in its top-level `id` field. The `reference_id` you saw is a separate field nested inside `external_user_details`. A quick check before sending the request is whether the value begins with `uprof_`.